**Q: The Computer access toggle won't turn on in our Claude Enterprise org, which uses CMEK. I take it that also shuts off desktop chats and browser use?**

That setting has a narrower reach. Computer access lets Claude use a member's computer in cloud runs of scheduled tasks and in chats on the web or in the mobile apps. With a customer-managed encryption key (CMEK) on Claude Enterprise, it is off and you can't turn it on.

The setting doesn't govern chats in Claude Desktop on that computer. Browser use is handled by Claude in Chrome, which lets Claude use a member's browser and has its own setting. You reach it from the Claude in Chrome item under **Organization settings** in claude.ai, at https://claude.ai/admin-settings/browser-extension.